**Quality guidelines: measured effect on the meal plan prompt**

Quality guidelines, a numbered list of qualities that the output should have, were tested on a meal plan prompt for Claude in Claude Academy's Claude with Amazon Bedrock course. The baseline prompt, which had no guidelines, earned an evaluation score of 3.92. The version with six guidelines, such as listing all portion sizes in grams, scored 7.86, more than double the baseline. These figures describe that one test.